To tell Claude Code what a user record must hold, a prompt can pair every field name with a short statement of type and constraint. Four of the eleven lines from one such definition read:

```
id: "UUID primary key",
role: "enum: 'user' | 'admin', default 'user'",
status: "enum: 'active' | 'inactive' | 'suspended', default 'active'",
created_at: "timestamp, auto-generated",
```

The same list marks `email` as unique and validated and `password_hash` as a bcrypt hashed password. This is the User data model of the sample user-management API prompt in the appendix of Anthropic's guide "Scaling agentic coding across your organization".